**Specification: an internal command-line tool for Claude Managed Agents**

This tool wraps the agent endpoints of Claude Managed Agents. An agent is the persisted, versioned object that holds a model, system prompt, tools, MCP servers and skills; sessions reference it by ID.

*Commands.* The API has five agent operations, and the tool exposes one command for each.

| Command | Request |
|---|---|
| `create` | `POST /v1/agents` |
| `list` | `GET /v1/agents` |
| `show` | `GET /v1/agents/{id}` |
| `edit` | `POST /v1/agents/{id}` |
| `retire` | `POST /v1/agents/{id}/archive` |

All three writes use `POST`, update included. `show` and `edit` share a path and differ only in method.

*No delete command.* Agents have no `delete`, so archiving is the terminal lifecycle state and the only thing `retire` can call.

*Confirmation for `retire`.* Before sending the request, the tool prints these consequences and asks the operator to type the agent ID:

1. The agent becomes read-only.
2. Sessions already using it continue to run.
3. No new session can reference it.
4. There is no unarchive, so the step cannot be undone.

The command accepts one ID at a time and stays out of scheduled jobs, because a production agent must never be archived as routine cleanup.

*The `launch` helper.* A sixth command starts a session through the Python SDK. With no flag it passes the string `agent=agent.id`, which selects the latest version. When pinning is requested it sends the object form, whose `version` is an integer:

```python
session = client.beta.sessions.create(
    agent={"type": "agent", "id": agent.id, "version": agent.version},
    environment_id=environment_id,
)
```